An analyst at an investment firm is assessing a medical device company's patents. Searching is only part of her job, so she checks whether the patent plugin she uses in Claude has anything for uploading files or downloading many items together.

Her plugin is IP Author, which the Claude marketplace lists for patent search and analysis. Besides its search tools and its tools for inspecting applications, IP Author lists three whose names concern documents and downloads:

- `document_upload`
- `document_status`
- `bulk_download`

Two of the names share the `document_` prefix, one naming upload and the other status. The third names bulk download, and the plugin's listing separately says that users can "Prepare downloadable research artifacts." Whatever the analyst gathers carries the listing's condition that results are research support, not legal opinions, and should be reviewed by qualified counsel.